**Checklist: running and reviewing a demanding Code session in Claude Desktop**

Each item notes the Claude Desktop release that introduced it: v1.11187.4 (2026-06-05) or v1.12603.1 (2026-06-11).

**Before the work starts**

- Arrange the projects in the Claude Code sidebar. Version 1.11187.4 added two methods, dragging to reorder and sorting A→Z.
- Decide on effort. Ultracode, an option that v1.11187.4 added to the effort slider, selected the highest effort level and also switched on dynamic workflows for the session. Choose it knowing that both effects come together.

**While commands run**

- Use the running-tasks button on the activity indicator to bring up the Tasks panel. The button was new in v1.12603.1.
- Open a Bash row in the Background tasks panel to read that command's output. From v1.12603.1 these rows opened to show it, with a live tail for a command still in progress.

**When reading the transcript**

- Expect formulas to be rendered. Math rendering for inline and block expressions reached Claude Code transcripts in v1.11187.4.
- Triple-click a code block to select all of it.
- Right-click for menu actions that copy a code block or a piece of inline code. Both this and the triple-click selection shipped in v1.11187.4.

**Version check**

A computer on v1.11187.4 had Ultracode, sidebar ordering and the transcript features, but it did not yet have the running-tasks button or Bash rows that open to show output. Those two arrived six days later in v1.12603.1.